**How did ABC Legal's staff react when the company first got Claude Enterprise? Did management have to push them?**

No pushing was needed, according to an Anthropic customer story dated August 17, 2026. Brandon Fuller, CTO of ABC Legal, a U.S.-based legal document delivery company, rolled out Claude Enterprise to its 1,100 employees earlier in 2026. Teams in service of process, eFiling and appearance counsel operations, along with marketing, compliance, finance and others, began building automations on their own without being asked. Fuller credits how easy connectors and tools were to use: "They saw the ease of use of connectors and tools, and suddenly we had people all over the organization automating the tasks that had always eaten up their day."